**Tracking a dream's token counts**

Token counts read just after canceling a dream may not be the last ones, because the numbers can go on changing after the cancel. Earlier in the life of this asynchronous memory-reorganizing job, they sit at zero during `pending` and then update during `running`. The Claude API's beta Dreams API reports these so-far counts in the object named `BetaDreamUsage`.